**Q: Someone claimed that Claude's thinking is ZDR eligible across the board, with no fine print. True?**

The eligibility is real, but it comes with a condition. Thinking, Claude's reasoning before it answers, is eligible for zero data retention (ZDR). Restrictions apply to the models designated as Covered Models, so "no fine print" overstates it. Check whether the model you call is a Covered Model, and which restrictions come with that, before you treat its requests as unrestricted.

Scope matters as well. The endpoint that this eligibility applies to is `/v1/messages`, the Messages API endpoint, used with `thinking`. An accurate summary is that thinking on `/v1/messages` is ZDR eligible, subject to the restrictions on Covered Models.